Early on, an agent mostly needs broad coverage; later, specific needs appear. An email may require confirmation, a question may require its own UI, an action may require auditing, and searches may need to run in parallel. For agents on the Claude API, the rule of thumb that matches this sequence is to begin with a bash tool and promote an action to a dedicated tool once it needs gating, rendering, auditing or parallelizing.